**Is writing "follow the schema exactly" in the tool description my only option?**

*I picked that habit up a while ago and assumed Claude Platform has no real enforcement for tool arguments.*

Enforcement exists, under the name strict tool use. Its purpose on Claude Platform is to enforce JSON Schema compliance on Claude's tool inputs, which are the arguments Claude passes when it calls one of your tools. If you have an inventory tool whose schema describes an item code and a quantity, strict tool use is the feature for holding the inputs to that schema. Descriptions still have their place, since writing an effective one is part of defining a tool. For schema compliance specifically, reach for strict tool use.